**Q: We lean heavily on prompt caching with Claude Haiku 4.5. What should I watch for if we add a manual thinking budget?**

Two things can bite you with extended thinking, the deprecated Messages API setting `thinking.type: "enabled"` with `budget_tokens`.

The first is changing the budget. If `budget_tokens` differs from one request to the next, cached messages miss. Pick a single budget for a conversation and keep it for every turn.

The second is cache pre-warming. It doesn't work with extended thinking, because a request with `max_tokens` set to 0 can't have a budget. The budget must be at least 1,024 tokens and less than `max_tokens`, which a value of 0 can't satisfy.